**Q: Can a tool result name another tool instead of returning text? Claude API, beta Messages.**

Yes. The beta Messages endpoint defines a `tool_reference` block (`BetaToolReferenceBlockParam`) that can be included in the `content` array of a `tool_result`. It has `type: "tool_reference"` and a `tool_name` string, and it accepts an optional `cache_control`.

```json
{
  "type": "tool_result",
  "tool_use_id": "call_004",
  "content": [
    {"type": "tool_reference", "tool_name": "get_weather"}
  ]
}
```

The `tool_name` must be 1 to 256 characters long and match `^[a-zA-Z0-9_-]{1,256}$`, so it is limited to letters, digits, underscores and hyphens. That length ceiling differs from the one on the `name` field of a `tool_use` block, which allows at most 200 characters.